Priya runs monitoring for a logistics firm on Claude Enterprise. She wants a record of what Claude does inside her colleagues' spreadsheets to land in the tracing system she already operates, and she is about to paste in the full ingest path, ending in `/v1/traces`, that her other services use.

The feature she needs is the custom OpenTelemetry collector for Claude for M365, the Claude add-ins for Excel, PowerPoint, Word, and Outlook. It is available to Claude Enterprise organizations and to direct-provider deployments on Amazon Bedrock, Google Cloud Vertex AI, Microsoft Foundry, or an LLM gateway.

Its `otlp_endpoint` setting takes only the collector's base URL: a full URL that begins with `https://` and does not end in `/v1/traces`. The add-in builds the paths itself, appending `/v1/traces` for spans and `/v1/logs` for log records. Priya should enter:

```text
https://otel-collector.example.com
```